**Beginner question: do I retype the prompt and tool list for each task, and am I locked out once the agent starts?**

Neither. Claude Managed Agents (beta) stores an agent as a reusable, versioned configuration with specific tools enabled, and sessions reference it by ID. This Python example turns off two tools:

```python
agent = client.beta.agents.create(
    name="Script Writer",
    model="claude-opus-5-6",
    system="You write clean, well-documented code.",
    tools=[
        {
            "type": "agent_toolset_20260401",
            "configs": [
                {"name": "web_search", "enabled": False},
                {"name": "web_fetch", "enabled": False},
            ],
        },
    ],
)
print(agent.id, agent.version)
```

The `agent_toolset_20260401` type enables the prebuilt tools, including bash, file operations and web search. Once a session is under way, its event stream lets your application handle events and steer the agent while it runs.